Claude Fable 5.2 has a 1M-token context window, 128K maximum output and a 512-token minimum for caching, and it uses the tokenizer of Claude Fable 5.1. Its request rules also come from Claude Fable 5.1. Thinking cannot be turned off, and effort defaults to `high`. Prefill and sampling parameters are unsupported. A forced `tool_choice` is answered with a 400 error. A response from `claude-fable-5-2` can end with the stop reason `refusal`.